**At most 1,568 visual tokens per page**

Whichever Claude model handles the request, the image of a single PDF page never uses more than 1,568 visual tokens. A 10-page PDF would therefore spend up to 15,680 visual tokens on page images, apart from its text tokens. This per-page ceiling exists because the Claude API sizes PDF page images to stay inside the Standard resolution tier's limits.